Anjali is building a small dashboard that shows plugin authors what is wrong with their shared GitHub marketplace, and she needs to know which JSON keys to display.

Her data comes from Validate Plugin Marketplace Repository (`POST /v1/organizations/plugin_marketplaces/validate_repository`, Plugins API, Claude Enterprise organizations only). An example 200 response has this shape, with placeholder text in the names and messages:

```json
{
  "commit_sha": "9fceb02d0ae598e95dc970b74767f19372d61af8",
  "manifest_error": "manifest_error",
  "manifest_error_code": "marketplace_sync_manifest_not_found",
  "plugin_errors": [
    {
      "error": "error",
      "error_code": "marketplace_sync_plugin_missing_manifest",
      "name": "name"
    }
  ],
  "plugin_warnings": [
    {
      "name": "name",
      "warnings": [
        {
          "error_code": "marketplace_sync_zipball_symlink_dangling",
          "message": "message"
        }
      ]
    }
  ],
  "ref": "main",
  "total_plugin_count": 0,
  "type": "plugin_marketplace_validation_report",
  "valid": false
}
```

She puts `valid`, `ref`, `commit_sha` and `total_plugin_count` in the header and shows `manifest_error` with `manifest_error_code` beneath. Each `plugin_errors` entry carries `name`, `error` and `error_code` directly, while each `plugin_warnings` entry has a `name` and a nested `warnings` list of `message` and `error_code` pairs.